**Re-ranking by ID**

Re-ranking by ID means that Claude, when reordering search results by relevance, answers with the unique identifiers of text chunks rather than their contents. The Claude Academy course "Claude with Amazon Bedrock" describes it as much faster than re-ranking by full text. Claude only needs to return a simple list, with no copying of entire document sections:

```json
["1p5g", "51n3", "ab83"]
```